**Q: Claude's memory of Anthropic's APIs can lag behind releases. Is there something official that gives it current reference material while it writes my integration?**

Yes: the `claude-api` skill. An Agent Skill is a package of material that Claude loads when a task calls for it, and this one is open source. It hands Claude detailed, up-to-date API reference, SDK documentation and best practices for building applications on Anthropic's platform.

Its scope is two surfaces. The first is the Messages API. The second is Claude Managed Agents, which is in beta. If your integration targets either one, the skill gives Claude current documentation to work from as it helps you write the code.